Opening night is close, and a theatre's stage-management assistant on Claude Fable 5.1 must not change behavior. Its developer still wants to learn how much earlier reasoning is lost when the app trims cue lists from old turns. He assumes that testing means flipping a switch for the whole account.

The opt-in is narrower than that. Under preserved thinking, the API checks replayed `thinking` blocks against the system prompt, tools and messages that produced them. A request field chooses the result of a mismatch: `drop_block` loses the reasoning after the edit, and `error` fails the request. Setting it opts in only the request that carries it.

So he replays saved conversations with `drop_block` in a test runner, and live traffic is untouched. The field stays out of production code until the history edits are fixed; otherwise every conversation that breaks today loses reasoning or fails at once.